**Notifying the user about urgent incoming mail**

Flagging new messages whose subject mentions "urgent" or "asap" takes three lines of TypeScript in a listener's handler in the email-agent demo (Anthropic's claude-agent-sdk-demos repository):

```typescript
const subject = email.subject.toLowerCase();
if (!subject.includes("urgent") && !subject.includes("asap")) return;
await context.notify(`Urgent email: ${email.subject}`, { priority: "high" });
```

Here `email` is the `Email` that just arrived and `context` is the `ListenerContext`, the two arguments the handler is given. For the code to run on arrival of new mail, the listener's configuration sets `event: "email_received"`.